**Can default effort differ per team in Claude Enterprise, or is it org-wide only?**

It can differ per team. On a Claude Enterprise plan, a custom role can have its own default effort level, meaning the effort level that new conversations start at. A role's default effort applies to new conversations on that role's default model.

There's one upper limit: the role's default effort can't be higher than the organization's effort cap, the maximum level the organization allows, for the default model. Members can still change the effort level in any conversation, within the organization's cap for that model and any cap set by their custom role. Custom roles only affect members whose role is set to "Custom."